Each autumn a vineyard cooperative shelves the season's claude.ai projects by archiving them. The developer of its bookkeeping tool added a rule that skips archived projects, assuming their labels were frozen, and now the year-end listing has gaps.

That rule can go. The labels are project tags, which classify Claude Enterprise usage and cost, and the Admin API for them (beta, for eligible Claude Enterprise organizations) reads and sets an archived project's tags like any other project's. In Python:

```python
client = anthropic.Anthropic()

project_tags = client.beta.organization.apps.projects.tags.update(
    "claude_proj_01KGp4eZNug9ri4kE35RSppq",
    tags={"cost_code": "CC-2075"},
)
```

Deletion behaves differently: a request for a deleted project returns `404`. Timing also matters. A tag counts in reports only from the moment it's set, so tagging an archived project now doesn't move the season's earlier usage to the new value.